**Our workstreams are basically a chain of pull requests. What does project-artifact do with those, and is `gh` mandatory?**

For software projects whose workstreams are pull requests, the status page built by Anthropic's project-artifact plugin numbers the PR sequence, which makes the dependency order obvious. It also pulls live PR, CI and review state through the `gh` command-line tool. The plugin's README lists the `gh` CLI as an optional requirement meant for PR-driven projects, so it matters for a setup like yours but is not a general prerequisite of the plugin.